**Q: Is there a hook for outgoing messages in a Claude Code mod, and can I tell whether Claude or a mod sent one?**

Use the `session.send` event. It fires when a message is about to leave, whether it comes from the SendMessage tool or from a mod. The event gives you the recipient in `e.to`, the content in `e.text`, and the origin in `e.origin.kind`, which is either `model` or `plugin`. Return `next(e)` to pass the message through unchanged. This hook shows a toast notification for each outgoing message:

```javascript
on('session.send', async ($, e, next) => {
  $.ui.toast('Outgoing (' + e.origin.kind + '): ' + e.text)
  return next(e)
})
```